`aud` and `iss` are two claims to compare against known values in an Idira Secure Workload Access JWT-SVID, the short-lived JWT that a workload exchanges for Claude API access through Workload Identity Federation. The audience claim, `aud`, should contain `https://api.anthropic.com`. The issuer claim, `iss`, should be the same issuer URL that you registered with Anthropic. An `aud` that doesn't match is corrected by requesting the JWT-SVID with the Anthropic audience.